**`BetaAutoResumeMiddleware` in the Python SDK**

`BetaAutoResumeMiddleware` makes the Anthropic Python SDK resume paused turns automatically, using the Claude API's Resumable Messages beta. It goes in the client's `middleware` list, and `max_resumes` limits the resuming requests of each turn. After streaming, get the final message and inspect `stop_details`.

```python
from anthropic import Anthropic, BetaAutoResumeMiddleware

client = Anthropic(middleware=[BetaAutoResumeMiddleware(max_resumes=3)])

with client.beta.messages.stream(
    model="claude-opus-5-6",
    max_tokens=32768,
    messages=[{"role": "user", "content": "Write a 20,000-word guide to SQL indexes."}],
) as stream:
    response = stream.get_final_message()

print(response.stop_details)
```